Preserved thinking makes self-managed history trimming a special case in the Claude API. When your own code summarizes or cuts older turns, the messages that a kept turn's thinking followed no longer exist. On Claude models with preserved thinking, that thinking then fails the prefix check, which can mean a 400 error. Two ways out exist: remove the thinking from the kept turns, or send `"drop_block"`, an option that depends on the `thinking-binding-controls-2026-08-01` beta.